**Q: I just made a rule with hookify and I'm in the middle of a long Claude Code session that I'd hate to close. I heard there's no need to restart. True?**

That's true. New rules from the hookify plugin are active immediately. The hookify hooks are already loaded, and they read the new rule files on the next tool use, so you can stay in the same session.

The `/hookify` command ends by having Claude tell you so: "Rules are active immediately - no restart needed!" The command's notes advise testing rules right after creating them, and the plugin's README does this by asking Claude to run a command that should trigger the rule.